# Incident review: a Claude Code policy file that had no effect

**What IT deployed.** At a company on Claude Enterprise, IT pushed this endpoint-managed policy (settings installed directly on devices) to Linux workstations:

```json
{
  "allowedMcpServers": [{"serverName": "github"}],
  "deniedMcpServers": [{"serverName": "filesystem"}],
  "allowManagedMcpServersOnly": true,
  "allowManagedPermissionRulesOnly": true,
  "allowManagedHooksOnly": true
}
```

The file was meant to allow only the approved `github` MCP server, block `filesystem`, and make the managed allowlist the only one in force, with deny lists still merging from all sources. It was also meant to stop users and projects from adding permission rules, and to let only managed and admin-approved hooks run. None of it applied.

**First suspect: the path.** The file sat at `/etc/claude-code/managed-settings.json`, which is correct for Linux. The macOS location is `/Library/Application Support/ClaudeCode/managed-settings.json`, and Windows uses `C:\Program Files\ClaudeCode\managed-settings.json`.

**Second suspect: a developer override.** This was ruled out by the priority order. Managed settings rank first, above command-line arguments, `.claude/settings.local.json`, `.claude/settings.json` and `~/.claude/settings.json`, in that sequence.

**Actual cause.** Running `/status`, which reports the active managed source, showed server-managed settings. An Owner had saved one unrelated key in the admin console. The two channels share a tier and a JSON format but do not merge. Server-managed settings are checked first, and any key there causes the endpoint-managed settings to be ignored completely.

**Resolution.** The Owner copied the full policy into the server-managed settings.